When an issuer empties its published key set, the Claude Tag Custom Gateway sample keeps verifying tokens with the keys it fetched earlier until those keys hit the key age limit. From then on, tokens from that issuer receive 503 until a usable key is published. A related gap concerns where keys come from: the gateway follows the key-set URL in the issuer's discovery document to any HTTPS host, without pinning it to the issuer's host. Both appear among the accepted known limitations of anthropics/claude-tag-wif-gateway-sample, to be reviewed before production use.